**`!` negation in Claude Code deny and ask rules**

A `Read` or `Edit` pattern that begins with `!` in a Claude Code deny or ask rule is a gitignore negation. It removes the paths it matches from the `path` or `./path` rules (those relative to the current directory) listed before it in the same source. Take these two entries, in this order, in one settings file's `deny` list:

```text
Read(*.env)
Read(!sample.env)
```

Every file whose name ends in `.env` is blocked at any depth, apart from files named `sample.env`. Order matters: a `!` rule placed first carves nothing out.